**Threads in my Claude Code project can't install from our private package registry or call our internal API. It all works on my laptop, where the token lives. Which project option do I flip?**

Change the cloud environment, not the project. In Claude Code Projects (public beta), each new cloud thread starts in the project's cloud environment. When cloud threads need an internal API, a private package registry, or a token your machine normally holds, these parts of the environment are the ones to adjust:

- **Network access**: which domains threads can reach
- **Network secrets**: which secrets are added to their requests
- **Setup scripts**: what gets installed before Claude starts

Cloud threads use a default environment until you select one in **Project settings > Environment**, so confirm that the project points at the environment you edited.